**Q: I've been around standards work for years, and I'd expect dropping a feature from MCP to need its own formal proposal. So that's two SEPs, one to deprecate and one to remove?**

Only one is needed. Under SEP-2596 (created 2026-04-17), the Model Context Protocol requires a SEP, its formal proposal type, to deprecate a feature, but carrying out the removal does not get a SEP of its own. The questions that call for community review are whether to retire the feature and which migration path to offer, and the deprecation SEP carries both. When that SEP reaches Final, the project is committed to removal and the earliest date is fixed. Executing the removal on schedule adds no new judgment, so it is handled as a Core Maintainer decision during release preparation.